**How do I look up one plugin marketplace if I already have its ID?**

Call the Get Plugin Marketplace endpoint, which is part of the Plugins API in the Claude API:

```
GET /v1/organizations/plugin_marketplaces/{marketplace_id}
```

The `marketplace_id` path parameter is a string that starts with the prefix `marketplace_`, for example `marketplace_01HxQ3v9KpZ2mTn8RwLc4Ys7`. Put that whole ID, prefix included, at the end of the path, and the response describes that single marketplace. Keep in mind that the Plugins API is open only to Claude Enterprise organizations. Claude Platform (Claude Console) organizations and organizations with HIPAA readiness enabled can't use it.